**Q: What formulas does quote-build use for cut time when it isn't simulating toolpaths?**

A: The feature path of the Claude for Manufacturing quote-build skill computes cut time per feature from the cutting data for the material and tool class, in three steps:

```
spindle speed = SFM × 3.82 ÷ tool diameter
feed = speed × chip load × flutes
time = cut length ÷ feed
```

SFM and chip load come from the cutting data. Tool diameter, flutes, stepover and depth of cut are treated as assumptions and are named on the operation. The reason is that the estimator's confirmation at Gate 3 covered the operation list, not the tooling. Chamfers use the effective cutting diameter or the plant's fixed feed, never the nominal diameter.